Claude Platform on AWS supports the beta Usage and Cost Analytics endpoints, `/v1/organizations/analytics/usage` and `/v1/organizations/analytics/cost`, and authorizes calls to them through the IAM actions `ListAccountUsage` and `ListAccountCost`. Each request is regional: it reports only on workspaces located in the region of the endpoint that received it. The legacy Admin API reports, `GET /v1/organizations/usage_report/messages` and `GET /v1/organizations/cost_report`, are not offered on this platform at all.